During a design review of a brick-oven manufacturer's parts-lookup agent, a colleague asks how Anthropic can tell that the proxy at the far end really belongs to the company. The agent reaches its private MCP server through an MCP tunnel, a Claude Platform feature in research preview, and the answer lies in the CA certificates registered on that tunnel. Anthropic verifies the inner TLS connection to the company's proxy against them.

These certificates are managed in the Claude Console, in the **Certificates** section of the tunnel's detail page, where **Add certificate** registers one. After a successful addition, the list displays the certificate's fingerprint and expiry, and the slot count in the section header goes up. The developer can show the reviewer that row as evidence of which CA is registered and when it expires.